Teams that reach Claude through Microsoft Foundry, Google Vertex AI or AWS Bedrock cannot use the `/install-github-app` quickstart command in Claude Code to set up Claude Code Action. That guided method is limited to those who use the Anthropic API directly. For the three cloud providers, the README of anthropics/claude-code-action directs readers to docs/cloud-providers.md.